`dialogExpiry` and `/model` are two remedies in Claude Code for a turn that ended because the Fable usage-credits consent prompt was dismissed or closed unanswered. Setting `dialogExpiry` to a longer value, or to `"never"`, gives you more time to respond to the prompt. Running `/model` takes a different route: it lets you switch the session to a model that doesn't bill usage credits.